The written-consent skill in Anthropic's claude-for-legal repository offers two ways past its no-precedent hard stop. The first is to paste or upload any recent unanimous written consent (UWC) from the company, in any category; the format is extracted, not the substance. The second is to say "draft from a generic template anyway — I'll adjust the formalities myself". That choice has to be stated explicitly and is not inferred. It is intended only for users who know they will rework the resolution language, recital style and authorisation block by hand before circulation.